**Q: A task in my Claude project finished, but I don't see the full output in the main chat. Where did it go, and where are the files it made?**

A thread's full results stay in the thread that did the work, so open that thread to read them. Each new thread shows up in the project conversation, and clicking it opens it.

Files a thread produced have a second home: the project's **Context** tab, found next to **Threads** in the Overview pane beside the conversation. That tab also lists the files and folders you added yourself. This is how Claude Projects work in the public beta on Pro, Max, Ultra, Team, and Enterprise plans.